The campaign-plan skill in Anthropic's marketing plugin assigns typical metrics to each of its five earned channels. PR/media is measured by coverage, share of voice and referral traffic. Guest content is measured by referral traffic and backlinks. Influencer/partner work uses reach, engagement and referral conversions. Community uses mentions, engagement and referral traffic. Reviews/ratings are judged on review volume, rating and conversion lift.